**Removing the claude.ai link from commits made by Claude Code**

*Commits and pull requests from my web sessions have a claude.ai session URL in them. How do I get rid of it?*

Use the `attribution.sessionUrl` setting. Claude Code 2.1.183 (June 19, 2026) introduced it so that the claude.ai session link can be left out of both commits and PRs. It was added for two kinds of session: web sessions and Remote Control sessions. That means one setting handles the commit messages and the pull requests you're seeing from the web. If your Claude Code version is older than 2.1.183, update first; `claude --version` shows what is installed.